Ten things in a single Claude-powered app might deserve measurement, yet an eval needs test examples and a grading method that match one specific job. Examples suited to an agent loop differ from those for a classifier or a summarizer, and so does the scoring. The practical move is to pick the feature whose result is needed soonest and pin the eval to it. The resulting rule is one flow per eval.